Priya builds sales tooling at a software vendor. Her one agent researches a prospect, picks case studies, prices the deal and writes the proposal, and a teammate asks whether breaking it up is worth the trouble.

The Claude Cookbook recipe "Multiagent: coordinate a specialist team" (published May 3, 2026) concedes that a single Claude Managed Agents agent with all the tools could write such a proposal. It still uses a coordinator with three specialist subagents, for three reasons. Each role sees only its own tools, bulky reading stays in a subagent's context, and the coordinator controls order and hand-offs.

In the Python SDK, she creates each specialist as its own agent, then passes their IDs in the coordinator's `multiagent` field, which is part of the Managed Agents beta (`managed-agents-2026-04-01`):

```python
multiagent={
    "type": "coordinator",
    "agents": [prospect_researcher, case_study_picker, pricing_modeler],
},
```